A Claude Code session can involve more than one repository, for example when a user adds one with `/add-dir` or starts the session in a folder that contains several. Since the week of December 14–18, 2026, Anthropic has given every repository in the session its own tab, and sessions launched from a multi-repository folder are supported. The command that displays these tabs is:

```
/diff
```